Volunteers who maintain a public library's catalog site want to type a request in plain language and have a branch pushed to staging by their own code. For that, Claude has to know the action exists and what input it takes.

In Claude Managed Agents (beta, header `managed-agents-2026-04-01`), they create an agent with a custom tool, a tool that the agent calls and the client runs. With the Python SDK:

```python
from anthropic import Anthropic

client = Anthropic()

agent = client.beta.agents.create(
    name="Release Agent",
    model="claude-opus-5-6",
    tools=[
        {
            "type": "custom",
            "name": "deploy",
            "description": "Deploy a Git branch to staging",
            "input_schema": {
                "type": "object",
                "properties": {
                    "branch": {"type": "string", "description": "Branch name"},
                },
                "required": ["branch"],
            },
        },
    ],
)
print(agent.id)
```

The `input_schema` declares one required string, `branch`. The printed ID starts with `agent_`, and the volunteers keep it, because the next step is creating a session for that agent.